"Which comes first, switching on the alerts or connecting the mail server?" asks a developer writing a rollout checklist for a museum's audio-guide content agents.

On self-hosted Claude Managed Agents, for which access is requested from your Anthropic account team, email comes first. It is configured once on the server, and only afterward is risk detection turned on for agents. Risk detection is the feature that sends mail about new high-risk sessions and paused agents. The setup has three steps:

1. Add the SMTP server to the settings file.
2. Set the password as `CMA_MAIL__PASSWORD` in the server's environment.
3. Restart the server.

Timing matters for the last step, because a restart fails any check that is running. To confirm that the servers use the settings, the developer looks for `risk detection digest email: on` in the startup log.